`add` and `list` on `client.beta().organization().workspaces().members()` are the Anthropic Rust SDK's beta methods for a workspace's set of members. They share the path `/v1/organizations/workspaces/{workspace_id}/members`. `add(MemberAddParams)` sends `POST` to it to put a member in the workspace, and awaiting the call returns `BetaWorkspaceMember`. `list(MemberListParams)` sends `GET` to it and returns `Page<BetaWorkspaceMember>`.

```rust
// add_params: MemberAddParams -> BetaWorkspaceMember
client.beta().organization().workspaces().members().add(add_params).await
```